Not every entry returned by the Claude Rate Limits API's `/v1/organizations/rate_limits` endpoint describes models, so a parser has to accept an entry with `"models": null` and no `display_name` on its group. Anthropic's sample response contains such an entry. Instead of per-minute request and token limiters, it carries a single limiter of type `enqueued_batch_requests`. The entry can be recognized by `group.type`, which is set to `"batch"`, the rate limit group for the Message Batches API.